**Is there a dedicated SDK method for outcomes in Claude Managed Agents, or how do I set one from Python?**

An outcome is sent as an event, using the same `client.beta.sessions.events.send` call that carries messages. The event type is `user.define_outcome`. It has a `description` of the deliverable, a `rubric` holding the criteria the harness grades against, and an optional `max_iterations`:

```python
STARTER_RUBRIC = """# Report rubric - starter, tune the criteria
- Output is a single `report.md` in /mnt/session/outputs/
- Every claim cites a source URL
- Includes a summary table with one row per competitor
"""

client.beta.sessions.events.send(
    session_id=session.id,
    events=[
        {
            "type": "user.define_outcome",
            "description": "Write a competitor-pricing report as report.md",
            "rubric": {"type": "text", "content": STARTER_RUBRIC},
            "max_iterations": 5,
        }
    ],
)
```

This event replaces `user.message` as the kickoff, so don't send both. A pricing job like this reads live data, so its agent needs `web_search` and `web_fetch` enabled.